**Q: CORS and that `instructions` thing: does every remote MCP server need them?**

Both are conditional in the deployment checklist of the `build-mcp-server` skill from Anthropic's `mcp-server-dev` plugin. CORS headers should be set if browser clients will connect to the remote streamable-HTTP server. The `instructions` field should be set if tool use needs hints. The skill's FastMCP (Python) scaffold, whose tools are `search_items` and `get_item`, shows such a hint:

```python
mcp = FastMCP(
    name="my-service",
    instructions="Prefer search_items before calling get_item directly — IDs aren't guessable.",
)
```

The TypeScript scaffold passes the same `instructions` string when constructing `McpServer`.